A support lead at a design agency notices that one teammate seems more restricted than the organization's configuration suggests, and he wonders whether the settings report he pulled is wrong. The report came from the Claude Compliance API endpoint `GET /v1/compliance/organizations/{organization_id}/settings`, which returns a `SettingRetrieveResponse` object. That object holds the resolved settings in force for one organization at read time, and its values reflect the enforced state. Limits that come from a member's role are not reflected, so the report can be accurate while saying nothing about a restriction tied to the teammate's role. When he scans the list, each setting appears at most once, and the settings come in a fixed relative order.